Claude Opus 5.5 can stress-test a life change after it has analyzed a financial plan. The user describes the scenario in a follow-up prompt, for example: "What if I lose my job at 57 and can only find work at $120K? How does that change the Roth conversion window?" Opus 5.5 then re-runs the entire analysis and traces how that single variable ripples through income, taxes, withdrawal sequences and the long-term success rate.